**`end_block_index` always exceeds `start_block_index`**

`end_block_index` in a `search_result_location` citation is always greater than `start_block_index`, so the Claude Messages API never returns an empty range into a search result's `content` array. At least one text block is covered. A wider gap means several consecutive blocks: a start of 1 and an end of 4 covers blocks 1, 2 and 3, and `cited_text` then concatenates the full text of all three.